# Questions and Answers: What Every Official MCP SDK Has in Common

**Are there separate SDKs for servers and for clients?**
The official Model Context Protocol (MCP) SDKs are organized by language, and each one handles both roles. With the SDK for a given language, a developer can build an MCP server, which exposes capabilities, or an MCP client, which is an application that connects to servers.

**My server will run on the same machine as the client at first and move elsewhere later. Will I need another SDK?**
No. The way a client and server communicate is called a transport protocol, and local as well as remote transport protocols are supported across all the official SDKs. A developer using the Ruby SDK, for instance, has both options.

**Is type safety limited to certain languages?**
It belongs to the shared baseline. Each official SDK supports protocol compliance with type safety, whether the language is Rust, Ruby or PHP.

**Do these shared abilities depend on the SDK's tier?**
They do not. Official SDKs are sorted into Tier 1, Tier 2 and Tier 3, yet server creation, client creation, both kinds of transport, and type-safe protocol compliance apply to all of them.

**What does differ from one SDK to another?**
Support for protocol revisions, meaning versions of MCP, can differ, because every SDK adopts new ones on its own schedule. The documentation for the chosen SDK states which revisions it supports, and its page also offers installation instructions and examples.